**When our security server blocks a prompt through Inference hooks, I want the person to see an explanation. Can I write a few paragraphs, and can I use the same field for a friendly note when we approve?**

Keep it short, and use it only for denials. In Inference hooks (Claude Enterprise organizations only), the verdict your AI security server returns has a `deny_reason` field, which is a string or null of at most 500 characters. Longer values are truncated, so put the important part first.

The end user sees the text when `action` is `deny`. File frames, the requests sent to check an uploaded file, are the exception: there the reason might not reach the user. When `action` is `allow`, `deny_reason` is ignored, so a note attached to an approval goes nowhere.